**I'm porting Anthropic's ticket routing example from Python to PHP, and a teammate is doing Go. Where does the ticket text get inserted, and what's the variable called?**

In Python, the prompt is built inside `classify_support_request(ticket_contents)`, where an f-string template drops the ticket text between `<request>` tags:

```python
def classify_support_request(ticket_contents):
    classification_prompt = f"""You will be acting as a customer support ticket classification system.

    Here is the customer support request you need to classify:

    <request>{ticket_contents}</request>
    """
```

That snippet is shortened; the full prompt continues with formatting instructions, valid intents, and examples.

Only the variable name differs by language. The PHP version uses `$ticketContents`. The Go version uses `ticketContents`, as do TypeScript, C#, and Java. Whichever language you work in, the ticket text goes inside the `<request>` tags.